# Compartment ID or workspace ID? Two identifiers in a CMEK key policy

A workspace on Claude Platform on AWS has two identifiers that can appear in the AWS KMS key policy for a customer-managed encryption key (CMEK). They go in different places.

| | Compartment ID | Workspace ID |
| --- | --- | --- |
| Condition key | `kms:EncryptionContext:anthropic:compartment_uuid` | `aws:SourceArn`, as the end of a full ARN |
| Limits | Encryption and decryption | Every call, `kms:DescribeKey` included, when set in both statements |

**The compartment ID.** In the Claude Console, go to the Data retention page, choose the workspace in the dropdown at the top, and copy **Compartment ID** from under **Encryption key**. The Get Workspace endpoint reports the same value as `compartment_id`. It replaces `<COMPARTMENT_UUID>` in the condition of Anthropic's sample crypto statement:

```json
"Condition": {
  "StringEquals": {
    "kms:EncryptionContext:anthropic:compartment_uuid": ["<COMPARTMENT_UUID>"]
  },
  "ArnLike": {
    "aws:SourceArn": "arn:aws:aws-external-anthropic:*:<AWS_ACCOUNT_ID>:workspace/*"
  }
}
```

The sample's `kms:DescribeKey` statement carries the `ArnLike` part alone, so no compartment ID appears there.

**The workspace ID.** This one begins with `wrkspc_` and completes a workspace ARN:

```text
arn:aws:aws-external-anthropic:<REGION>:<AWS_ACCOUNT_ID>:workspace/<WORKSPACE_ID>
```

A compartment ID is the wrong value for `<WORKSPACE_ID>`. Full ARNs are needed when only named workspaces should reach the key on any call. In that case both service principal statements get a JSON array of ARNs as their `aws:SourceArn` value, the array covers each workspace already attached to the key, and `StringEquals` becomes optional.